**Code review: turning on compaction for a Claude API agent**

The change under review enables compaction, the Claude API's server-side edit that summarizes a conversation and carries on from the summary. It uses the token-threshold form, sets the custom `instructions` string to "Keep the summary brief.", and lists the expected saving without any cost for summarizing.

**Comment 1: `instructions`.** This string does not get appended to the default summarization prompt. It takes that prompt's place. With only a request for brevity, nothing tells the summarizer to keep the task-critical state that the default prompt would have preserved. Please either remove the custom string or rewrite it to spell out the state the agent needs in order to continue.

**Comment 2: form of compaction.** Check whether our platform offers on-demand compaction. Where it is available, Anthropic's docs prefer it over the token-threshold form chosen here. The Compaction page lists status and platforms.

**Comment 3: cost estimate.** Summarizing is not free. The summarization call is billed the same way as any other request, and it appears under `usage.iterations`. The estimate and our cost logging should both include it.

**Comment 4: session length.** Please attach the distribution of session lengths. Compaction pays only when a session grows long enough to need it. Of the two runs measured for Anthropic's platform docs, the long one saw about a third come off the bill and the short one saw no saving. If most of our sessions resemble the short run, this change adds configuration and returns nothing.